Following a merger, a ski-resort booking company has three engineering groups reaching Claude in three ways: one directly, one through AWS and one through Google Cloud. They want a shared design in which a fast model asks a stronger one for a plan, and they need to know whether all of them can use it.

Claude's advisor tool, which lets an executor model consult a higher-intelligence advisor model mid-generation, is supported on these platforms:

| Platform | Status |
| --- | --- |
| Claude API | beta |
| Claude Platform on AWS | beta |
| Claude Models on Google Cloud (Anthropic managed) | beta |

Each cloud group should confirm that it uses the specific offering named in the table. Requests include the beta header `advisor-tool-2026-03-01`, and on the Messages API they add a tool of type `advisor_20260301` named `advisor` to `tools`.